**`read_only` guards the store, not every byte on disk**

`access: "read_only"` is a setting for a memory store attached to a Claude Managed Agents session. In a self-hosted sandbox (beta), it keeps the store safe because the worker never uploads anything from that store's directory. The downloaded files get weaker protection. The `bash` tool can still modify them, and so can custom tools or MCP servers that you serve from the sandbox. Such modifications stay local and never reach the store.